An email marketer's helper should comment on the look of competitors' landing pages. So far its tool hands Claude only scraped text, which says nothing about layout or color. The developer already has a `takeScreenshot` function that yields base64 PNG data.

A tool defined with `betaZodTool`, a beta helper in the Anthropic TypeScript SDK that describes input with a Zod schema, can return an image block from an async `run` function:

```typescript
import { betaZodTool } from "@anthropic-ai/sdk/helpers/beta/zod";
import { z } from "zod";

const screenshotTool = betaZodTool({
  name: "take_screenshot",
  inputSchema: z.object({ url: z.string() }),
  description: "Take a screenshot of a webpage",
  run: async (input) => {
    const result = await takeScreenshot(input.url);
    return [
      {
        type: "image",
        source: { type: "base64", data: result.screenshot, media_type: "image/png" }
      }
    ];
  }
});
```

Pass it in `tools` to `client.beta.messages.toolRunner()`, which sends the result back to the model. The image must be returned, since an error result accepts only a string or text blocks.